Claude Code Analytics API access is free for Claude Console organizations on the Claude API, and it has two prerequisites. First, the organization needs access to the Admin API. Second, it needs a Console Admin API key, which an organization admin creates on the Admin keys page in the Claude Console, at https://platform.claude.com/keys/admin-keys. The API then reports daily Claude Code productivity metrics for each user.